**Setting, removing or leaving a project tag alone**

To give a tag key a new value on a Claude project, send a string between 1 and 256 characters long. To remove the tag, send `null` for that key. To leave a tag untouched, don't name its key, and note that sending `{}` alters nothing at all. Up to 64 tag keys fit in one request. These changes go in the `tags` map in the body of Update Project Tags, part of the beta Admin API for eligible Claude Enterprise organizations. This body removes the tag `foo`:

```json
{"tags": {"foo": null}}
```